**Q: I want to audit every MCP tool call my agent makes, but I thought Claude Agent SDK matchers only took exact tool names. Must I list them all?**

You don't need a list, because a matcher can also be a regex. A matcher is the pattern that the Claude Agent SDK tests against the tool name to decide whether a hook callback runs. The regex `^mcp__` triggers the hook for any MCP tool whose name starts with `mcp__`. In TypeScript, on the `PreToolUse` event that fires before a tool call:

```typescript
const options = {
  hooks: {
    PreToolUse: [
      { matcher: "^mcp__", hooks: [mcpAuditHook] }
    ]
  }
};
```

Python uses `HookMatcher(matcher="^mcp__", hooks=[mcp_audit_hook])`. You define the audit callback yourself.